Complaints are arriving at the online shop where Diego is the only developer on call: customers hit an error when they try to pay. He has guesses but keeps jumping between them. Anthropic's knowledge-work engineering plugin, from `anthropics/knowledge-work-plugins`, has a `/debug` command that runs a structured debugging session. Diego types the problem in plain words right after the command:

```
/debug Users are getting 500 errors on the checkout page
```

The session then moves through four steps in a fixed order: reproduce, isolate, diagnose and fix. Claude helps him think through the fault systematically, so he first gets the error to happen again, narrows down where it comes from, works out the cause, and only then changes the code.